A community radio producer notices that Claude Sonnet 4.6 can discuss long-running local issues, yet it seems unaware of a story that broke a few weeks ago. She has read that Anthropic is constantly updating Claude's data, so the gap puzzles her.

The explanation is the knowledge cutoff, which is the date up to which a model's training data extends. Anthropic does keep updating Claude's data, but every individual Claude model still has its own cutoff and may not be aware of events or information from after that date. Claude Sonnet 4.6 was trained on data up until August 2025. The producer should find the cutoff for the exact model she uses, compare it with the date of her story, and get anything later from her own reporting. The Models overview page in the Claude Docs has more detailed information about the models.